# How to detect a changed memory without fetching its text

The `anthropic_beta_memory` data source in the Anthropic Terraform provider (public beta) can show that a memory, a text document in a memory store, has changed while leaving the text itself out of the response.

**1. Ask for the basic view.** The `view` argument accepts "basic" or "full" and decides whether a `memory` or `memory_version` in the response includes its `content`. Retrieve operations default to `full`, so a retrieval without the text needs "basic" set explicitly. List, create and update operations default to `basic`.

```hcl
data "anthropic_beta_memory" "check" {
  memory_store_id = "memstore_..."
  memory_id       = "mem_..."
  view            = "basic"
}
```

**2. Expect a null `content`.** This read-only attribute normally holds the memory's UTF-8 text, up to 100 kB (102,400 bytes). Under `view=basic` it is `null`.

**3. Read the two attributes that remain set.** `content_size_bytes` gives the size of the content in UTF-8 bytes, and `content_sha256` gives its digest. Both are populated regardless of `view`.

**4. Hash the local copy and compare.** `content_sha256` is the SHA-256 digest of the UTF-8 `content` bytes, written as 64 lowercase hex characters. The server applies no normalization, so a client hashing the same bytes gets the same value. A mismatch means that the local copy differs from the stored memory.

**5. Reuse the hash when updating.** The locally computed digest also serves as the value for a `content_sha256` precondition on update.